A vendor of veterinary-clinic software sells to customers who each prefer a different cloud. Its assistant asks Claude for quick replies and hands declined questions to a backup model. The architect needs to know where that combination is offered.

The combination is fallback with fast mode, which is listed as stable on:

- Claude API
- Amazon Bedrock
- Amazon Bedrock (bedrock-runtime)
- Claude Platform on AWS
- Claude Models on Google Cloud (Anthropic managed)
- Claude Models on Google Cloud (Google managed)
- Microsoft Foundry

Two platforms need adjustments for client-side fallback and self-written retries. On Claude Models on Google Cloud (Google managed), do not send the `fast-mode-2026-02-01` beta, because a standard-speed request with it returns a 400 error. On Microsoft Foundry, where fast mode has its own model IDs, name a deployment of a different model without `-fast` for each fallback.